**Q: I hit my claude.ai usage limit halfway through a refactor. Do I have to come back and restart Claude Code by hand once the limit resets?**

Usually not. Claude Code v2.1.234 and later has a Boolean setting called `autoContinueAtUsageLimit`, and its default is `true`. When a claude.ai usage limit stops your session, Claude Code waits in that open session and picks the task up again automatically after the reset.

If you would rather decide each time, switch it off in `~/.claude/settings.json`:

```json
{
  "autoContinueAtUsageLimit": false
}
```

With `false`, Claude Code no longer begins the wait by itself. The usage-limit options menu still lets you start a wait manually whenever you want one.